**`user.account_uuid` as the grouping key for Cowork cloud sessions**

`user.account_uuid` holds the user's account UUID in Cowork's OpenTelemetry events, and it is the attribute to use when grouping events from cloud sessions by user. The alternatives are unreliable there. `user.id` can change during a cloud session, and `user.email` can be absent from one, for example when a scheduled task runs in the cloud. Like the other account attributes, `user.account_uuid` appears on first-party deployments only. Monitoring is available for Team and Enterprise plans.